**Q: If the same section name shows up twice in the settings file, the server just combines them or takes the later one, right? This is self-hosted Claude Managed Agents.**

Don't count on either. A self-hosted Managed Agents server treats two sections with the same name as a settings error and logs a message containing `a key is written twice`. The merging is your job.

Say the file has one `mail` section with the host and port, and a second `mail` section lower down with the username. Move everything into a single `mail` section, delete the other one, and restart the server. The same fix applies to any section name that appears twice.